Whenever a ticket lands in the wrong queue, the claims supervisors ask Tomoko why the system put it there. Her current sorting tool returns a label and nothing else, so she can only shrug and reread the ticket herself.

A classifier built on a large language model (LLM) such as Claude addresses that gap. As the Claude Cookbook guide "Classification with Claude" (May 19, 2024) points out, LLMs can give natural language explanations and justifications for their actions. That ability makes the classification process more interpretable and more transparent, because a person can read the reasoning behind a decision. The guide lists explainable results among the things its readers learn to design for, and it uses chain-of-thought reasoning as one of its techniques. Tomoko can work through its insurance ticket example in Python and apply the approach to her own queues.